**Where do I get the Claude Code plugin for IntelliJ, and is the place I download it from run by Anthropic?**

The plugin is distributed through the JetBrains Marketplace, at https://plugins.jetbrains.com/plugin/27310-claude-code-beta-. Install it from there, then restart IntelliJ IDEA. The same two actions apply to the other supported JetBrains IDEs, such as PyCharm or GoLand.

Anthropic does not run the Marketplace. It is third-party software, and Anthropic doesn't endorse, maintain or audit it. Anthropic's part is submitting the Claude Code plugin for publication there.

The plugin does not contain the Claude Code CLI, so the `claude` command has to be installed separately before the plugin can launch it.